**Four misconceptions about Claude on Amazon Bedrock**

**"Bedrock is too limited for ordinary work."** The core is all there at general availability (GA), just as on the Claude API, Claude Platform on AWS, Vertex AI and Microsoft Foundry. That covers Messages, streaming, tool use, PDF input, adaptive thinking and effort, extended thinking, prompt caching at 5 minutes and 1 hour, citations, search results content blocks, 1M context windows, token counting, and the bash, text editor and memory tools.

**"If the core works, server-side extras do too."** No platform has more gaps. Among server-side tools, web search, web fetch, code execution and the advisor tool are absent. So are Agent Skills (Messages API), programmatic tool calling, the MCP connector and self-hosted sandboxes, the Message Batches, Files and Models APIs, message threads, `inference_geo` and OpenTelemetry API spans. An application needing one uses the first-party Claude API surface or another approach.

**"Bedrock support is the same for every model."** Claude Fable 5.2 and Claude Mythos 5.2 are served on `bedrock-runtime` only, as are Claude Opus 5.6 and Claude Sonnet 5.6 unless Mantle is added. That endpoint's limits govern them, and token counting is unconfirmed for Fable 5.2 and Mythos 5.2.

**"Bedrock never accepts more than the Claude API."** Computer use is a counterexample. The beta `computer_20251124` tool still works on Bedrock with Claude Opus 5.5, Claude Sonnet 5.5, Fable 5.2 and Mythos 5.2. On the Claude API and Google Cloud, Opus 5.5 and Sonnet 5.5 take `computer_toolset_20260801` only, and Fable 5.2 and Mythos 5.2 reject `computer_20251124` on every platform but Bedrock. The leniency ends at `computer_20250124`, which Sonnet 5.5, Fable 5.2 and Mythos 5.2 reject everywhere.